A tabletop game-master app runs campaigns lasting hundreds of turns. To keep requests small, its code deletes old messages from the middle of the history. On Claude Fable 5.2, the Messages API now rejects those requests.

Claude Fable 5.2 uses preserved thinking, so changing an earlier message invalidates the thinking blocks that come after it, and by default the Messages API refuses the request. Two routes shorten a history without triggering this error. One is context editing. The other is compaction, which summarizes the conversation, on the condition that no earlier turns are kept after the summary.

The developer should replace the home-made trimming with one of those. Outside of context editing and compaction, the history should be append-only: new turns are added at the end and existing ones stay untouched. This has two benefits on Claude Fable 5.2. The cache hit rate remains high, and none of the model's thinking gets dropped.